The MCP Scientific Computing Interest Group is open to anyone. People join through the #scientific-computing-ig channel on the MCP Contributors Discord, where MCP stands for Model Context Protocol. The group's meeting type is the Working Session, whose purpose is use-case sharing and technical discussion. The charter lists both the frequency and the duration of these sessions as TBD (to be determined).